The **wrong tunnel**, in a Claude Enterprise MCP tunnel domain or ID correction, is another tunnel that became involved with your install. It counts as involved if the install or an added host used its ID or tokens, if setup ran for it, or if it lists the install's certificate authority (CA). Its involvement triggers cleanup steps 2 and 3: comparing CA fingerprints and revoking credentials on that tunnel. Without it, skip both. On research preview tunnels, the procedure requires release 3.0.0 or later.